**Q: I've shipped plenty of SDK integrations, and before starting a custom Zoom meeting UI on the web I'd like to know where people usually trip up.**

The `zoom-meeting-sdk-web` skill, part of the partner-built Zoom plugin in anthropics/knowledge-work-plugins, lists five common failure points. The first is taking the wrong route by choosing Video SDK instead of Meeting SDK Component View, the embeddable option of the Zoom Meeting SDK for Web. The second is having no backend endpoint that produces the signature. Third comes the wrong password field, since Component View uses `password` and not `passWord`. The fourth is missing the OBF/ZAK requirements for meetings outside the app account. The last is missing SharedArrayBuffer headers when higher-end meeting features are expected.